**Replacing a first running result: JSON example (Claude API)**

Replacing a first running result means overwriting the block that marked an async call as running. Here Claude answered job 12's first running result with an empty response, which was left out of `messages`, and the job then finished:

```json
{
  "role": "user",
  "content": [
    {
      "type": "tool_result",
      "tool_use_id": "toolu_01",
      "content": "Job 12: 227 passed, 1 failed: test_login"
    }
  ]
}
```

On a message thread, a later request can't alter an earlier message. The application edits its own copy and replays the conversation in a new thread.